Halfway through a long refactoring session, a backend developer finds `Its agent definition was not restored` in the transcript of her Claude Code agent team. The notice says that the folder the teammate's definition file came from is not trusted. She worries that fixing it means throwing away the lead session.

The lead session can keep running. The `--debug` log names the untrusted folder. She opens another terminal, changes to that folder, and starts Claude Code there once:

```bash
claude
```

She then accepts the trust dialog. The next time Claude Code brings the teammate back, it re-applies the subagent definition the teammate was spawned from. This step is hers to take: the notice tells Claude not to change trust settings on the user's behalf. The folder must be the exact one named, because trusting a parent folder doesn't count.